**Our SWA tokens live exactly one hour. Is that too long for Anthropic, or right on the line?**

One hour is on the line and allowed. For Claude Workload Identity Federation with Idira Secure Workload Access (SWA), the trust domain's `jwt.token_ttl` must be `3600` seconds or less. By default, Anthropic rejects a JWT-SVID (the short-lived token holding your workload's SPIFFE ID) that lasts longer than that.

Confirm the value on the trust domain before you create anything in the Claude Console. If someone later raises it above `3600`, the longer-lived tokens are rejected under that default. This setting lives on the Idira side and is separate from `token_lifetime_seconds`, a field on the Claude federation rule.